`actions/github-script@v8` offers a JavaScript route to the GitHub OIDC token that Workload Identity Federation exchanges for Claude API access. Its `core.getIDToken(audience)` call gives the same capability as requesting the token with curl. Pass `https://api.anthropic.com` as the audience, and make sure the workflow or job has `id-token: write`:

```yaml
- name: Fetch GitHub OIDC token
  uses: actions/github-script@v8
  with:
    script: |
      const fs = require('fs');
      const token = await core.getIDToken('https://api.anthropic.com');
      fs.writeFileSync('/tmp/gha-jwt', token);
```